**Result counts of 1-5, 5-15 and 15+**

How much an enterprise search answer should be condensed depends on how many results came back. A set of 1-5 results counts as small, 5-15 as medium, and 15+ as large, and a different summarization strategy applies at each size. These bands are set by the knowledge-synthesis skill, which guides Claude inside the enterprise-search plugin of Anthropic's knowledge-work-plugins repository on GitHub.